Rule R6, "Invisible modifications," in the English language arts reference of Anthropic's `k12-lesson-differentiation` skill keeps the same text, prompt and core task across tiers where pedagogically possible. Three things can differ: scaffolds embedded in student materials, optional teacher-provided supports during conferring, and the depth of the extension or reflection prompt. Four should not: the text students read, the writing purpose or prompt, the structural challenge the standard targets, and the topic or context.